Turning on the Compliance API for a whole Claude Enterprise deployment happens in one step that covers all linked organizations together. Who takes that step depends on how the enterprise is managed. When Centralized Management is in place, the person is an owner of the parent organization. Otherwise, the enablement belongs to the Claude Enterprise primary owner.